The founder of a small startup is asked by his board for a detailed plan covering the next half year. His engineers build with AI agents, and he doubts that a plan that long will survive contact with their pace.

Fiona Fung, Director of Engineering for Claude Code and Claude Cowork, described a matching experience at Code w/ Claude SF 2026. When she first joined the Claude Code team, she said, the team wrote "a pretty good six month roadmap." So many things then changed because of Claude Code that the roadmap was out of date by month three. Fung explained that the old norm of heavy pre-planning existed because coding time was expensive. With engineering speed and throughput different, her team changed how it plans sprints and moved to what she calls just-in-time planning, meaning the right amount of planning at the right time.